The conversation's message list keeps growing while a summary is written, so a Python program hands the summary request `history.copy()` rather than the live list, and runs it on a single worker thread:

```python
from concurrent.futures import ThreadPoolExecutor

import anthropic

client = anthropic.Anthropic()
executor = ThreadPoolExecutor(max_workers=1)

sent = len(history)
pending = executor.submit(
    client.beta.messages.create,
    model="claude-opus-5-6",
    max_tokens=16000,
    system=SYSTEM,
    betas=["compact-2026-09-04"],
    messages=history.copy(),
    compaction={"type": "summarize"},
)
```

`SYSTEM` holds the system prompt, and `sent` records the message count. Regular turns include the same `betas` value. This is how the Claude Python SDK starts background compaction, a beta feature, with Claude Opus 5.6.